**The `model` filter works for our org rate limits. Can I add it to the per-workspace call too?**

No. In Claude's Rate Limits API, `model` is a query parameter of the organization endpoint, `/v1/organizations/rate_limits`, and of that endpoint alone. The workspace endpoint, `/v1/organizations/workspaces/{workspace_id}/rate_limits`, doesn't accept it.

Workspace entries do include a `models` list, so you can filter them yourself. In the Python SDK with an Admin API key:

```python
import anthropic

client = anthropic.Anthropic()

for entry in client.organization.workspaces.rate_limits.list(
    "wrkspc_01JwQvzr7rXLA5AGx3HKfFUJ"
):
    if entry.models and "claude-opus-5-6" in entry.models:
        for limit in entry.limits:
            print(limit.type, limit.value)
```

By default this call returns only the workspace's overrides. If nothing matches, the model's group has no override and the organization's limits are inherited.